To terminate TLS for sandboxed commands on Windows, a user of the Anthropic Sandbox Runtime (srt) can skip placing the MITM certificate authority in the certificate store of the sandbox user. That store is consulted only by Schannel clients, which never run in the sandbox. For this reason `initialize()` has stopped checking whether `windowsTrustCa()` or `srt-win user trust-ca` was used, although both can still be called. The configuration key that this applies to is `network.tlsTerminate`.